A lasting reference to an Anthropic RBAC (role-based access control) Role should store the role's `id`, not its name. The reason is that a built-in role's name is Anthropic's own label for the access the role grants, and Anthropic may change it. In the Anthropic Terraform provider, that name is exposed as `display_name` on the `anthropic_beta_rbac_role` data source, alongside the read-only identifier:

```
- `id` (String) ID of the RBAC Role.
```